A research analyst at a wealth manager spends her mornings copying numbers from several data vendors and from the firm's own warehouse. She would like an assistant that reaches those sources itself and shows where each figure came from.

Claude for Financial Services, Anthropic's offering for financial firms, connects to pre-built data sources. They include LSEG, FactSet, S&P Global (Capital IQ), Morningstar, PitchBook, Moody's, Dun & Bradstreet, Daloopa, Box, Databricks, and Snowflake. Firms can also connect their own internal data, which would cover her in-house numbers.

On tracing figures, Anthropic says that Claude cites its sources so teams can check the work. Anthropic adds that Claude can link figures and claims back to the underlying data and documents, which lets teams verify work before they act. The analyst can follow a citation back before a number goes into her report.